**Making sure the end of Claude's reply is spoken**

A voice assistant that synthesizes text only after seeing `.`, `!` or `?` leaves any trailing words without such punctuation sitting in its buffer when Claude's stream closes. Those words need their own final text-to-speech request. In the Claude Cookbook's Python pattern for sending a `claude-haiku-5-5` reply to ElevenLabs sentence by sentence, that request follows the streaming loop and runs under the condition `if sentence_buffer.strip():`.

```python
# after the Claude stream has ended
if sentence_buffer.strip():
    audio_gen = elevenlabs_client.text_to_speech.stream(
        voice_id=VOICE_ID,
        output_format="mp3_44100_128",
        text=sentence_buffer.strip(),
        model_id="eleven_turbo_v2_5",
    )
    sentence_audio = io.BytesIO()
    for chunk in audio_gen:
        sentence_audio.write(chunk)
    audio_chunks.append(sentence_audio.getvalue())
```